**Q: If a self-hosted Claude Code runner gets force-removed, its sessions always go back in the queue, don't they?**

There is one exception. The Claude Compliance API activity `claude_code_runner_deleted` records a self-hosted runner being forcibly removed from its pool. The sessions assigned to that runner were returned to the pool queue, unless a session had already been requeued repeatedly. Such a session was marked stuck and was not requeued again. So after a forced removal, look for stuck sessions before assuming that all of them are waiting in the queue.

```
GET /v1/compliance/activities?activity_types[]=claude_code_runner_deleted
```

Deleting a whole pool is a different activity, `claude_code_runner_pool_deleted`.